**A teammate claims that any change to conversation history, no matter who makes it, ruins Claude's saved thinking. True?**

Your teammate is merging two different cases. For models with preserved thinking, it matters where the change is made. Server-side context management on the Claude API, such as context editing (beta header `context-management-2025-06-27`), never invalidates thinking blocks on those models. Edits made in your own client are the risky ones. If your application rewrites or alters an earlier turn before sending the request, it can invalidate the thinking blocks in every assistant turn that comes after the edit, not just the turn you touched. When you want a smaller context on such a model, having the API do the clearing avoids that risk.